Anthropic's speed-to-lead skill, part of the Small Business plugin, sorts inbound inquiries into four buckets, each tied to an action. Hot means route to a human now. Qualified means reply and book. Unclear means reply with one question. Out of scope means reply honestly and refer the person on. The buckets are defined in the skill's reference file `qualification.md`, alongside the business owner's stored criteria.